**Q: I turned on OpenTelemetry in Claude Code and I get metrics and events, but nothing shows what the model actually sent back. Is there an event for the raw response?**

There is, but enabling telemetry alone doesn't produce it. Claude Code logs the event `claude_code.api_response_body` (its `event.name` attribute is `"api_response_body"`) only when the environment variable `OTEL_LOG_RAW_API_BODIES` is set. Events travel over the OpenTelemetry logs/events protocol, so you also need a logs exporter:

```bash
export CLAUDE_CODE_ENABLE_TELEMETRY=1
export OTEL_LOGS_EXPORTER=otlp
export OTEL_LOG_RAW_API_BODIES=1
```

The event covers successful API responses. A request that fails is recorded by a different event, `claude_code.api_error`, so don't look for failures among the response body events.